Before running code that creates, updates or fetches Zoom meetings against `https://api.zoom.us/v2`, a developer needs an access token of the Server-to-Server OAuth kind and at least two scopes, `meeting:read` and `meeting:write`. Those two scopes are a minimum. These requirements come from the Prerequisites list of the Meeting Lifecycle example file, part of the rest-api skill in the partner-built Zoom plugin for Claude, which is published in anthropics/knowledge-work-plugins.